**Low-effort billing texture: source and fallback**

Low-effort billing texture is the billed-token profile that the cost-plausibility screen multiplies by a Claude tier's prices to project its low-effort cost. Usually the round-0 diagnostic, an early profiling step, has already produced it from cells run on the old model. If the only texture on hand comes from the baseline's own effort level, it is first discounted by the effort ratio measured in round 0. Skipping the discount inflates the low cell by roughly that ratio, which pushes a tier toward being silently excluded.